**What a Claude Code mod is**

A mod is a kind of Claude Code plugin that alters the way Claude Code looks and behaves. Its working parts are event handlers written in JavaScript or TypeScript. When something happens in a session, Claude Code calls the handler for that event. A tool call is one such event, a submitted prompt is another, and so is the drawing of a part of the interface. A handler has three options: it can watch the event, change it, or take it over.

Mods exist so that you can add a feature of your own to Claude Code, such as a pane, a command, or a rule for tool calls. A typical example is a pane that charts how full the context is after each request.

The vocabulary needs some care, because Claude Code uses the word "hook" for two different things. A *settings hook* is configured in a settings file and runs on an event as a shell command, an HTTP request, or a prompt. A mod's hook is one of its handlers, a function that runs inside Claude Code itself. Both kinds respond to events, but they differ in where they are defined and where they execute.

Three surfaces support mods: the Claude Code CLI, the Code tab of the Claude Desktop app, and the VS Code extension.